**Which Claude Tag Terraform operations still work under a restricted compliance configuration?**

Removing a channel works. Setting up a channel, attaching a Bundle, and changing a setting don't, because the Claude Tag API (beta, Claude Enterprise organizations only) refuses those requests. Zero data retention is one example of a restricted compliance configuration.

Removal also differs from the usual procedure. Ordinarily the API refuses to remove a channel where Claude is on and returns `slack_channel_enabled`, so you apply `enabled = false` beforehand. Under a restricted compliance configuration, the API removes the channel even while Claude is on. Leave `enabled` as it is and don't change it first. Removing a channel takes its sessions and memory with it, and you can't undo that.